**Q: As I understand it, in Claude for Financial Advisors the advisor decides which custodian accounts make up a household, and the data pull doesn't settle it. Is that right?**

Yes. For systems that hold accounts and owners but no household object, Anthropic's Claude for Financial Advisors rules say: "Which accounts make up a household is the advisor's to say." A read, the pull of data from the system, cannot answer the question. The reason is that names are an unreliable guide to membership. A joint account, a trust account or an account under a maiden name can each belong to the household without matching the members' names. Claude is therefore told to search by name, show what came back, and ask the advisor which accounts belong before the read goes out.